A compliance manager preparing an AI product for the European market has a finished internal assessment in hand. He asks whether it can double as the formal check that a regulator's regime may demand.

It cannot. The aia-generation skill, which drafts AI impact assessments in the ai-governance-legal plugin of Anthropic's claude-for-legal repository, says its output doesn't constitute any regulatory conformity assessment. Where a regime such as the EU AI Act requires a formal conformity assessment, the skill treats that as a separate exercise. That exercise requires external legal review and technical documentation beyond what the skill produces.

If a regime that applies to his product does require one, the manager needs to plan it as its own piece of work, with outside legal review and additional technical documentation.